`status` and `previous_status` hold a Security posture attestation's value on an `org_security_control_attestation_updated` activity in the Activity Feed of Anthropic's Compliance API. `status` is `completed` (Completed), `accepted_risk` (Accepted risk), or `control_failed` (attested as Failed), and it is absent when the attestation was cleared. Reviewed on an information-only control is recorded as `completed`. `previous_status` is the value before the change, drawn from the same three, and is absent when `action` is `attested`.